A developer at a travel startup has built an assistant on Claude, and users keep asking it about things that happened this week. She wants the assistant to draw on what is online now as well as what the model already knows.

Anthropic addressed this need on May 7, 2025, when it introduced web search on the Anthropic API. Web search is a tool that gives Claude access to current information from across the web. With it enabled, developers can build Claude-powered applications and agents that deliver up-to-date insights, with citations back to the source material.

She turns it on by enabling the web search tool in her requests to the Messages API. At launch, it was available for Claude 3.7 Sonnet, the upgraded Claude 3.5 Sonnet, and Claude 3.5 Haiku.